**Building an incremental sync of our plugin catalog. What date filters exist, and can I use one as a cursor?**

`GET /v1/organizations/plugins` in the Claude Enterprise Plugins API supports four, each taking an RFC 3339 timestamp: `created_at[gte]`, `created_at[gt]`, `created_at[lte]` and `created_at[lt]`. They narrow the list by creation time, but `created_at[gt]` makes a poor cursor. A plugin can show up in the list carrying a `created_at` that predates your last run, and a filter on that run's time would skip it. Store the `id` values from each sync instead. On the next run, fetch the full list and treat any `id` missing from the stored set as new.